**What usage data does the code-modernization plugin collect, and can I turn it off?**

The code-modernization plugin for Claude Code collects usage counts, in whole numbers only, and a switch turns them off. They cover which commands run, how far a system gets, and what the plugin runs on: operating system, python status and path problems on Windows. They also cover which kinds of failure happen, namely python missing, being blocked by a permission rule, model errors and the plugin's own script errors. Separately, at session start, once per version and machine, the plugin says what it runs on. The Telemetry section of the plugin's README has the details.